**I've been asked to write our company's process for Agent Skills from scratch. What stages should it have, and where do we begin?**

Use a six-step lifecycle for each Agent Skill:

1. Plan
2. Create and review
3. Test
4. Deploy
5. Monitor
6. Iterate or deprecate

Begin with planning, before anyone writes a `SKILL.md` file. Look for workflows that are repetitive, that are prone to errors, or that depend on specialized knowledge. Next, map those workflows to roles in your organization. From that map, decide which workflows are candidates for Skills. Those candidates move on to the create-and-review step.